**Replacing a glibc build of Claude Code on a musl system**

When `ldd --version 2>&1 | head -1` mentions `musl` but the Claude Code binary on disk is the glibc variant, the two don't match, and errors about missing shared libraries such as `ld-linux-x86-64.so.2` can follow. Start by removing the installation. If the distribution is Alpine Linux, add the packages that the Alpine Linux setup instructions for Claude Code name before going further. The last step is running the Claude Code install command, which puts the musl binary in place.